**Why does MacOS-MCP need UV, and how do I install it?**

UV is a package manager, and MacOS-MCP, the open-source MCP server for macOS desktop interaction, uses it to run its package in a managed Python environment. That is why UV appears among the minimum requirements in the Claude marketplace listing for MacOS-MCP. The listing gives this installation command:

```
curl -LsSf https://astral.sh/uv/install.sh | sh
```

The command fetches UV's install script from astral.sh and pipes it to `sh`. For detailed installation instructions, the MacOS-MCP listing sends readers to the UV documentation at https://docs.astral.sh/uv/.